A small import business in Manchester has received a formal complaint that needs a reply. The HR administrator handling it is not a lawyer, the company has none on staff, and she does not know where to look for one.

The internal-investigation skill in the employment-legal plugin of Anthropic's claude-for-legal repository tells non-lawyers who need an attorney, solicitor, barrister or other authorised legal professional to contact their professional regulator for a referral service. It lists these bodies:

- the state bar in the US;
- the SRA or Bar Standards Board in England & Wales;
- the Law Society in Scotland, Northern Ireland, Ireland, Canada or Australia;
- otherwise, the jurisdiction's equivalent.

For Manchester, that means the SRA or Bar Standards Board. The skill gives this pointer because, in its words, untrained replies to agencies and demand letters "regularly create more exposure than the underlying allegation did."